A two-person shop sells a white-label FAQ bot built on Claude through Azure, so far to gyms and bookstores. While drafting a comparison chart for the website, one founder types "ready for health data by default" in a cell, and the other asks whether that is true.

It overstates things. Claude in Microsoft Foundry offers HIPAA readiness as a data handling arrangement that an organization requests. It is meant for organizations that handle protected health information (PHI), and Foundry counts as an eligible service only if the organization meets the requirements.

An accurate cell would say that the arrangement is available on request, with conditions. Anthropic's guidance titled Data handling on Claude in Microsoft Foundry gives the requirements and whom to ask, and anyone with HIPAA requirements should read it before sending data.